Two teams at a language learning company use `claude-haiku-5-5` and have related worries about preserved thinking's prefix check, which fails a thinking block when the content before it has changed since Claude produced it.

The first team's calls pass through a third-party library on the way to the Claude API, and their blocks keep failing. Their own request objects look fine. The useful comparison is between what the library actually sends and what the team's code handed it. If the two differ, the library's maintainer needs to hear about it.

The second team has no error, only a suspicion, and doesn't use Claude Code. They capture the request bodies of one whole conversation, choosing one that includes a compaction or a tool change. Then they compare each body with the one before it, leaving out the new turns, and look for anything earlier that moved or changed.